**Verdict table for a preserved-thinking diff**

These verdicts apply to fixes on Claude API models such as Claude Fable 5.1 and Claude Haiku 5.5, where history edits invalidate later `thinking` blocks. An attribution line is `prefix_diff.py`'s description of one edit between two requests, and the slice is the set of replayed conversations.

| Observation | Action |
|---|---|
| Line goes to MATCH | Keep the diff |
| Pair diff output unchanged | Either a wrong diagnosis, or a miss where the slice never ran that path; extend the slice, not the claim |
| Line clears, quality eval moves | Record it; revert unless made for safety |